**`ls -ld /mnt /mnt/memory`: verifying the macOS memory setup**

`ls -ld /mnt /mnt/memory` confirms that a Mac can host Claude Managed Agents memory stores in a self-hosted sandbox (beta). Run it after `apfs.util -t`, which builds the `/mnt` link from the `mnt` line in `/etc/synthetic.conf` with no restart:

```bash
sudo /System/Library/Filesystems/apfs.fs/Contents/Resources/apfs.util -t
ls -ld /mnt /mnt/memory
```

Expect the first output line to end with `/mnt -> System/Volumes/Data/mnt`. The second should list the worker's user as owner of `/mnt/memory`. If both hold, you can start the worker.